# Questions and answers: credentials in Claude Code 2.1.326

Four changes in Claude Code 2.1.326 (November 16, 2026) depend on how a session is signed in.

**I have a saved claude.ai login, but this session runs on an API key. Can Claude message my session on another machine?**
No. The release began refusing Claude's messages to a session on another machine whenever the sending session uses an API key, auth token, profile or workload identity beside a saved claude.ai login.

**Can I send a `--bare` session to the background?**
If it runs on an unapproved API key, usually not. Version 2.1.326 refused that move in most setups. Starting it in the background directly has its own condition. This command exits with an error if the background service lacks the key:

```bash
claude --bare --bg
```

**I switched accounts while "Continue automatically at usage limit" was waiting. Why did it not continue?**
The option was changed so that it stops, shows a notice and sends nothing when your login changes during the wait. The same happens when the login ends.

**My self-hosted runner has no `gh` installed, yet sessions can call `gh api`. Where does the sign-in come from?**
Linux and macOS sessions on a self-hosted runner with no `gh` received a built-in `gh api` by default in this release. Its calls go via Anthropic, and Anthropic adds the session's GitHub sign-in, if there is one. To turn the built-in command off, use `--use-anthropic-gh false`.